Dmitri, a release manager, set up a guard meant to intercept any attempt by Claude to push to a repository. A technical writer then asked Claude to push her changes from the Claude tab of Claude Desktop on 3P (third-party), and the guard never fired.

The guard is a hook, which runs at a set point in a session, and its `if` condition was `Bash(git push *)`. In the Claude tab, a hook whose `if` names a shell command doesn't run.

Dmitri moves the filtering into the script. He removes `if` from the hook, keeps `Bash` as the matcher, and has the hook's script read `tool_input.command` to decide whether the command is a push. If the script also looks at the tool name, it should expect `mcp__workspace__bash`, since that is the name the script sees for shell commands in the Claude tab.